**I'm about to build a Zoom Team Chat integration. Should I start by creating the app and sort out the auth details later?**

The Team Chat get-started guide in the Zoom plugin (`partner-built/zoom-plugin` in Anthropic's knowledge-work-plugins GitHub repository) puts a decision ahead of app creation. Its first step is to pick the integration type: user type, which uses the Team Chat API, or bot type, which uses the Chatbot API. The guide warns that a wrong choice here makes the auth, the scopes and the endpoints all mismatch. Each type has its own grant type and its own endpoint family, so setting up the app and credentials comes second, once you know which of the two you are building.